**Could you give me the exact commands that mark `v1beta1` as the only stored Agent Sandbox version? Self-hosted Claude Managed Agents on GKE, two environments, and I'm unsure whether each needs its own run.**

Run them once for the cluster, however many environments it hosts. There are four, one per custom resource definition:

```bash
kubectl patch crd sandboxes.agents.x-k8s.io --subresource=status \
  --type=merge -p '{"status":{"storedVersions":["v1beta1"]}}'
kubectl patch crd sandboxclaims.extensions.agents.x-k8s.io --subresource=status \
  --type=merge -p '{"status":{"storedVersions":["v1beta1"]}}'
kubectl patch crd sandboxtemplates.extensions.agents.x-k8s.io --subresource=status \
  --type=merge -p '{"status":{"storedVersions":["v1beta1"]}}'
kubectl patch crd sandboxwarmpools.extensions.agents.x-k8s.io --subresource=status \
  --type=merge -p '{"status":{"storedVersions":["v1beta1"]}}'
```

Every Agent Sandbox object in the cluster must be stored as `v1beta1` beforehand. Kubernetes doesn't verify this, and an object that you missed can't be read or deleted after `v1alpha1` is gone. Skipping the commands has its own cost: later GKE versions refuse new sandboxes.